`oauth.autoConnect` and `oauth.enterpriseManaged` were added in Claude Desktop v20.10192.0 (2026-12-29) for third-party (3P) deployments. Both signed users in to remote connectors listed in `managedMcpServers` without a press of Connect. The first used the user's Windows sign-in, and the second used the organization's identity provider, such as Okta. If a connector's entry lacked a setting that these options needed, the connector wasn't loaded.